During review of a meal-kit support bot, a Java engineer spots a line that treats the first piece of Claude's reply as reasoning without checking. She asks what happens when that piece turns out to be ordinary answer text.

It throws. In the Claude API Java SDK, each piece of a reply is a `ContentBlock`, which holds one of several variants, and `asThinking()` is an unwrap that throws on the wrong variant. It belongs with its boolean partner, `isThinking()`:

```java
if (block.isThinking()) {
    System.out.println(block.asThinking().thinking());
}
```

The other way to narrow a block needs no guard. `.thinking()` and `.text()` return `Optional<T>`, which works with `.ifPresent(...)` for one block or `.stream().flatMap(...)` across a whole response:

```java
block.thinking().ifPresent(t -> System.out.println(t.thinking()));

response.content().stream()
    .flatMap(b -> b.text().stream())
    .forEach(t -> System.out.println(t.text()));
```